# Questions and Answers on the Brand Voice Quality Check

*When does the check happen?*
The guideline-generation skill of the Brand Voice plugin, built by Tribe AI for Claude Cowork, has brand guidelines verified before they are presented. The quality-assurance agent, defined in `agents/quality-assurance.md`, does the verifying.

*How large must the "We Are / We Are Not" table be?*
It needs 4+ rows. The table is the core brand identity anchor and pairs each attribute with a counter, such as "Confident" with "Arrogant" or "Approachable" with "Casual or sloppy". Attributes come from the most consistent patterns across sources, and every row should have supporting evidence. The check also asks for at least 3 voice attributes with evidence.

*What must the tone matrix cover?*
The Tone-by-Context Matrix must cover at least 3 contexts. It rates each on formality, energy and technical depth and adds an example phrase. In the skill's illustration, those ratings are medium, high and low for cold outreach; high, medium and high for an enterprise proposal; and low, high and low for social media.

*Which confidence scores have to be present?*
Every section needs one, assigned by the method in `references/confidence-scoring.md`. High confidence calls for 3+ corroborating sources with explicit guidance found. Medium covers 1-2 sources or inference from patterns. Low applies to a single source, inferred content or conflicting data.

*What else is verified?*
All major sections must be populated, including Brand Personality and Content Examples if sources support them. All extracted elements need source attribution, no PII may be exposed, and open questions must include recommendations.